A legal operations specialist added his team's file store to a configuration file last week. Other tools have shown him green checkmarks for things that later turned out not to work, and he wants to know whether this checkmark means anything.

In the privacy-legal plugin from Anthropic's claude-for-legal repository, the cold-start-interview setup skill separates two states. A connector listed in `.mcp.json`, the file that declares MCP (Model Context Protocol) connectors, is only "available". A connector that actually responds is "connected". The skill says that confusing the two "destroys trust."

It therefore tells Claude to test the connection by calling a simple MCP tool, such as a list or a search, and to report ✓ only on a successful response. Configuration alone never earns a ✓. His entry in the file makes the connector available, and the checkmark depends on the test call.